**Zoom plugin upgrade checklist: smoke tests**

Step 4 of the upgrade checklist in the Zoom plugin, a partner-built Claude plugin in Anthropic's knowledge-work-plugins repository, is to re-run smoke tests, which are quick checks of basic function. For the Zoom Meeting SDK React Native wrapper, the checklist gives this sequence:

```
init -> isInitialized -> join/start -> cleanup
```

The step follows three file comparisons between versions and comes before the final re-validation of Android and iOS setup requirements.